Unsharing and resharing is the way to update a shared Claude chat snapshot, the view of a conversation that people see through its shared link. After the user unshares the chat and shares it again, the snapshot is updated to include any new messages. This step is needed because messages sent after a chat was first shared remain private by default. To unshare, open the "Share" menu, click the visibility dropdown, and change the chat from "Public" to "Private".